Get Organization Webhook Endpoint, a beta operation in the Claude API, returns a `BetaOrganizationWebhookEndpoint` object describing a webhook endpoint that belongs to the organization. An example 200 response has nine fields: `id`, `created_at`, `description`, `disabled_reason`, `enabled_events`, `name`, `state`, `updated_at` and `url`.

```json
{
  "id": "id",
  "created_at": "2019-12-27T18:11:19.117Z",
  "description": "description",
  "disabled_reason": "disabled_reason",
  "enabled_events": [
    "external_key.failed"
  ],
  "name": "name",
  "state": "disabled",
  "updated_at": "2019-12-27T18:11:19.117Z",
  "url": "url"
}
```